**Full JSON for a workspace-limited key**

*Need the complete AWS KMS policy statement that restricts an Anthropic CMEK key to chosen workspaces.*

Here it is. It takes the place of the `AllowAnthropicCMEKCrypto` statement in the policy of your customer-managed encryption key (CMEK):

```json
{
  "Sid": "AllowAnthropicCMEKCrypto",
  "Effect": "Allow",
  "Principal": {
    "AWS": "arn:aws:iam::915198916910:role/anthropic-cmek-client-us"
  },
  "Action": ["kms:Encrypt", "kms:Decrypt"],
  "Resource": "*",
  "Condition": {
    "StringEquals": {
      "kms:EncryptionContext:anthropic:org_uuid": ["<ORGANIZATION_UUID>"]
    },
    "StringEqualsIfExists": {
      "kms:EncryptionContext:anthropic:compartment_uuid": ["<COMPARTMENT_UUID>"]
    }
  }
}
```

Substitute your Anthropic organization ID for `<ORGANIZATION_UUID>`. In place of `<COMPARTMENT_UUID>`, list the compartment ID, which identifies a Claude workspace, for every workspace that uses the key. If the key already protects data, its policy needs one additional statement as well.